**Response windows suggested by `demand-draft`**

The `demand-draft` skill in Anthropic's litigation-legal plugin (claude-for-legal repository) has Claude ask what response window is reasonable given the claim. A response window is the time a demand letter gives the counterparty to comply. The skill offers three reference points: 14 days is common for payment demands, 30 days for cure, and 7 days for cease-and-desist. It adds a caveat that the contract or protocol may set the window, and it treats the window as a choice to confirm with the user for each matter.